# Decision Guide: Schedule, Run Now or Archive a Managed Agents Deployment

The beta Deployments API in the Claude API provides schedule types for recurring work, an endpoint for running a deployment now, and an endpoint for archiving one. In the paths below, `{deployment_id}` identifies the deployment.

**If the need is recurring,** the relevant concept is a schedule. `BetaManagedAgentsScheduleParams` describes a recurring schedule, and `BetaManagedAgentsSchedule` describes one together with computed runtime timestamps. Although both types are discriminated unions, there is no choice of kind to make at present, since cron is the only one currently supported.

**If the question is how to express the timing,** the format is POSIX cron with five fields. According to `BetaManagedAgentsCronScheduleParams`, matching is literal wall-clock matching, and the clock in question is that of the configured timezone. Its counterpart, `BetaManagedAgentsCronSchedule`, is the same 5-field POSIX cron schedule with computed runtime timestamps included.

**If the deployment should run now,** the endpoint named "Run Deployment Now" applies:

```
POST /v1/deployments/{deployment_id}/run
```

**If the deployment should be archived,** the call is again a POST, with another suffix:

```
POST /v1/deployments/{deployment_id}/archive
```

| Need | What to use |
|---|---|
| Recurring schedule | `BetaManagedAgentsScheduleParams` (cron only, currently) |
| Cron timing in a timezone | `BetaManagedAgentsCronScheduleParams` |
| A run now | the `/run` endpoint |
| Archiving | the `/archive` endpoint |